# Runbook: retiring a Slack channel or workspace that uses Claude Tag

Claude Tag session transcripts are available to Claude Enterprise organizations through the Compliance API's remote session endpoints, with a Compliance Access Key that has the `read:compliance_user_data` scope. They have no default retention period, but several Slack administration steps delete them.

**1. Check whether the planned change deletes transcripts.** These do:

- removing the channel from Claude Tag, apart from what a channel removal leaves
- deleting the channel in Slack
- disconnecting the Slack workspace or Enterprise Grid
- uninstalling the Slack app from a workspace

Removing the organization-wide installation from an Enterprise Grid leaves the transcripts in place.

**2. Export the transcripts you must keep first.** A deleted remote session stops appearing in the remote session endpoints, and the Compliance API cannot recover its transcript. The session endpoints are read-only, so the deletion comes from the administrative change and never from a call to them.

**3. Store each message whole.** Other Claude sessions and other bots posting in Slack can reach a Claude Tag session outside a person's turn. Most of those messages arrive in the transcript with the role `user` and a `delivery` object, which describes how the message arrived and, where recorded, who sent it. An export that keeps only `role` and `content` loses that information.

**4. Keep the Slack history separately if every post matters.** Claude does not receive every Slack post, so the transcript is not a complete record of the channel.

**5. Make the change** once the exported copies are saved.